**Beta types and async tools in the Claude Python and TypeScript SDKs**

The beta types in the Python and TypeScript SDKs include both parts of async tools: the `status` field on a `tool_result` and the wait tool, which Claude calls while a slow call is pending. Because of that, switching an async-tools program to `client.beta.messages.create` is a small edit. The `create` call changes, the type names change, and the rest of the program stays as written.